Creating an end customer's user profile and marking it as eligible for Enterprise Frontier Safeguards (EFS) can happen together on Claude Platform. SDK and CLI users do this through the beta create method. The create request needs two additions. One is the attestation field, whose spelling depends on the language: `policy_attestations`, `policyAttestations` for Java and PHP, or `PolicyAttestations` for C# and Go. The other, passed along with the call, is the `platform-efs-attestation-2026-11-05` beta.